`calendar:read:list_events` serves two Zoom Calendar endpoints in the Zoom plugin's granular OAuth scopes reference (`granular-scopes.md`, in Anthropic's knowledge-work-plugins repository). It is the scope for listing events, and it is also the scope for querying freebusy information for a set of calendars; `calendar:read:list_events:admin` is the alternative in both cases. The colors endpoint, which gets the color definitions for calendars and events, has a separate scope: `calendar:read:color` or `calendar:read:color:admin`.